Rosa runs a small bakery and does her thinking in Claude late in the evening, planning orders and staffing. Halfway through a chat about hiring a second baker, she wonders whether last month's profit can cover it. Her books are in Xero, and she would rather not leave the conversation to look.

The Xero plugin in the Claude marketplace fits this moment. Its listing describes it with the line "Access your Xero financials from any conversation," and it lets a user check their P&L (profit and loss), cash position, outstanding invoices, top customers and more directly from Claude. Rosa adds it with the "Add to Claude" button on the listing, then asks about her profit and the invoices still unpaid in the same conversation where she was weighing the hire.